Protection against removing an Agent Skill that still has versions has to come from the developer's own code once an integration stops sending `anthropic-beta: skills-2025-10-02` to the Claude API. Under that beta, the Skills API refused such a deletion with a 400 error, so a deployment script that targeted the wrong Skill ID was stopped if versions remained. After the header is gone, nothing refuses: the Skill and each of its versions disappear together. The call to find and guard, for example with a confirmation step, is `DELETE /v1/skills/{skill_id}`.